While scripting slide generation, a developer at an asset manager needs to show one figure leading to another and is tempted to type a little pointer symbol between them. The formatting standards of the pitch-deck skill, in the Pitch Agent plugin of Anthropic's anthropics/financial-services GitHub repository, rule that shortcut out.

Arrows and flow indicators are optional, but if they are used, they must be PowerPoint shape objects and not text characters. Text-based arrows (→, ⟹) should not appear in the final presentation. There are two accepted ways to make a proper arrow: PowerPoint's shape tools, or XML shape elements. Since the developer is working in code, the XML route suits him, and the skill's `xml-reference.md` file covers the implementation of arrow shapes at `xml-reference.md#arrow-shapes`.